Why can someone still create a long-term Amazon Bedrock API key after an administrator has blocked these keys for calling Claude? Creating a key and calling with it are governed separately. Policies that control generation decide the first. The second is what the block addresses: a call made with a long-term key, also named a bearer token, is denied on both `bedrock-mantle` and `bedrock-runtime`. An administrator who wants to restrict generation needs those other policies in addition to the Deny statements on `CallWithBearerToken` for `LONG_TERM` tokens.